**The Claude Console is the wrong place to make a self-hosted server's environment key**

Anyone looking in the Claude Console for a way to create an environment for their own workers on a self-hosted Claude Managed Agents server should switch to a terminal. Change to the top directory of the release archive, make sure `ANTHROPIC_API_KEY` holds the server API key, and pipe that key to the admin CLI. Both the environment and its key come from `cma-server-admin bootstrap`:

```bash
echo "$ANTHROPIC_API_KEY" | ./cma-server-admin bootstrap -base-url http://127.0.0.1:8400 -name my-env -key-file -
```